# Questions about prompt caching and mode switches in a Claude orchestration mode

Anthropic's Python example for the Claude API builds an orchestration mode, a session-level switch that gives the model standing consent to fan work out to parallel subagents. It runs on `claude-opus-5-6`. The switch relies on mid-conversation system messages, which are `{"role": "system"}` entries inside `messages`. Only some models and platforms support them, so confirm support first.

**Why not rewrite `system` when the mode changes?**
Leaving the top-level field alone keeps the cached prefix intact. Every request from the main loop passes the same `SYSTEM_PROMPT` for the whole session:

```python
with client.messages.stream(
    model=self.model,
    max_tokens=64000,
    system=SYSTEM_PROMPT,  # static for the whole session
    output_config={"effort": EFFORT},
    tools=[WORKFLOW_TOOL, BASH_TOOL],
    messages=self.messages,
    timeout=REQUEST_TIMEOUT_SECONDS,
) as stream:
    response = stream.get_final_message()
```

**Where does the mode notice go?**
It goes directly behind the new user message:

```python
self.messages.append({"role": "user", "content": user_input})
self.messages.extend(self._due_system_messages())
```

`_due_system_messages()` returns whichever notices are owed on this turn. The order does two jobs: no cached byte ahead of the notice changes, and the placement rule that a system message follows a user turn is met.

**Does `set_mode(False)` call the API?**
No. The `set_mode` method of the `ModeAgent` class only updates flags, and the notice travels with the next user turn.

**What if the mode is disabled before the model has heard about it?**
Nothing is queued. An exit notice is scheduled only when the mode was already announced.

**What if it is switched off and on again between two turns?**
Re-enabling cancels the pending exit notice, so the model never receives it.